Claude Code tasks on a Linux remote machine sometimes stop when Claude Desktop's SSH connection closes. One cause is systemd-logind ending the login user's processes at logout. An administrator who wants the tasks to continue can exempt that user, and the `KillExcludeUsers` setting is one way to do it. The processes end this way when a particular systemd-logind setting applies to the user and has the value `yes`. That setting is `KillUserProcesses`.